# Worked example: sorting a team's requests into Claude Code features

A lead developer collects four requests from her team and assigns each to a Claude Code extension.

The first request reads, "Claude should use pnpm, not npm, and run tests before committing." This is a project convention, so it goes in CLAUDE.md, the file that stores a project's context, conventions and instructions and that Claude sees every session:

```markdown
Use pnpm, not npm. Run tests before committing.
```

She keeps the file under 200 lines, since its content stays in every request.

The second request reads, "Linting should happen without anyone asking." She chooses a hook, because hooks automate actions. A hook runs a script, HTTP request, MCP tool call, prompt or subagent when Claude Code reaches a lifecycle event such as tool execution, prompt submission or compaction. Hooks execute outside the main conversation and cost no context, unless the hook returns output that gets added to the conversation as messages.

The third request reads, "The neighboring team wants the extensions we built." A plugin fits here. Plugins bundle a set of features so that it can be shared as a package.

The fourth request reads, "Several teams now have plugins, and we need one place to offer them." That is the job of a marketplace, which hosts collections of plugins and distributes them.

Her final assignment has CLAUDE.md holding the standing rule, a hook running the linter on an event, a plugin packaging the feature set, and a marketplace making the teams' plugins available together.